**List Session Threads and Get Session Thread (Anthropic beta API)**

List Session Threads and Get Session Thread are the endpoints in Anthropic's beta API for reading the threads of a session. List Session Threads takes a `session_id` and lists that session's threads. Get Session Thread adds a `thread_id` to the path and retrieves one thread. Both use the `GET` method.

```
GET /anthropic/v1/sessions/{session_id}/threads
GET /anthropic/v1/sessions/{session_id}/threads/{thread_id}
```